**Q: I'm about to finish the AI Capabilities and Limitations course on Claude Academy. Is there anything to do at the end, and should I dig out my earlier notes?**

Yes, find the task list you wrote in Lesson 1. The closing exercise, called "Your Commitment," sends you back to it one last time. For each task, you jot down a quick gut-read on two questions: where does the task land on the continuum of each of the course's four properties of AI, and what mitigations might it need? After going through the list, you choose a single task and a single change that you will make to your AI practice that week. The last step is to write that change down.